Validation or verification steps belong in an Agent Skill wherever it performs a critical operation, and feedback loops belong wherever a task is quality-critical. An Agent Skill is a set of instructions and scripts that Claude reads from `SKILL.md` and related files. Both items are in the code and scripts part of Anthropic's checklist, to be confirmed before sharing. One way to add validation is to have a script check a plan file such as `changes.json` before any changes are applied.